**Replaying a tool call after a pre-fetched result**

*Python SDK. The first message already has a search result, then Claude called my search tool. What should the follow-up request contain?*

Pass the tool in `tools` and send three messages: the user turn with its `search_result` block and question, the assistant turn with `tool_use`, and a user turn with the `tool_result`.

```python
client = Anthropic()

tool = {
    "name": "search_knowledge_base",
    "description": "Search the company knowledge base for information",
    "input_schema": {
        "type": "object",
        "properties": {"query": {"type": "string", "description": "The search query"}},
        "required": ["query"],
    },
}

def result(source, title, text):
    return {"type": "search_result", "source": source, "title": title,
            "content": [{"type": "text", "text": text}],
            "citations": {"enabled": True}}

tool_id = "toolu_01A09q90qw90lq917835lq9"

response = client.messages.create(
    model="claude-opus-5-6",
    max_tokens=1024,
    tools=[tool],
    messages=[
        {"role": "user", "content": [
            result("https://docs.company.com/overview", "Product Overview", "..."),
            {"type": "text", "text": "What does it do, and which plans offer it?"},
        ]},
        {"role": "assistant", "content": [
            {"type": "tool_use", "id": tool_id, "name": "search_knowledge_base",
             "input": {"query": "pricing plans"}},
        ]},
        {"role": "user", "content": [
            {"type": "tool_result", "tool_use_id": tool_id, "content": [
                result("https://docs.company.com/pricing", "Pricing Plans", "..."),
            ]},
        ]},
    ],
)
```

The `tool_use_id` matches the `id` of the `tool_use` block. Enable citations on every search result, because mixed settings cause an error. This `tool_result` may contain only `search_result` blocks.